Wei maintains a webinar site and needs to decide where the browser should download Zoom's supporting files from, including whether the team can serve them from its own servers. In the Zoom Video SDK for Web, the second argument of `client.init()`, called `dependentAssets`, settles this. The Zoom plugin's video-sdk skill in Anthropic's knowledge-work-plugins repository lists four choices.

`'Global'` is the default and points to `https://source.zoom.us/videosdk/{version}/lib/`. `'CDN'` points to `https://dmogdx0jrul3u.cloudfront.net/videosdk/{version}/lib/`. `'CN'` points to `https://jssdk.zoomus.cn/videosdk/{version}/lib`. The fourth option is custom: a full path to self-hosted assets.

To load from the CloudFront address, Wei would write:

```javascript
await client.init('en-US', 'CDN', { patchJsMedia: true });
```

If the team hosts the files itself, Wei replaces `'CDN'` with the complete path to those assets.